**Q: Claude's reply in the Code tab of Claude Desktop links to files it made. Can I view them inside the app, and does that depend on where the session runs?**

You can, and the supported file types depend on the session. In a local session, click a link to an HTML, PDF, or video file in Claude's reply, and the file opens in the Browser pane, the Code tab's built-in browser.

In an SSH or WSL session, click a link to an HTML file to preview that file in the Browser pane. If charts or tables in such a preview stay empty, the notice above the preview tells you why.